**Claude Ultra: price and usage?**

According to Anthropic's October 30, 2026 changelog entry, Claude's Ultra plan, previously named Max 20x, is $200 a month on the web. Its usage allowance is expressed as a multiple of the Pro plan: Ultra includes 10 times Pro's usage every week. Anthropic notes that additional usage limits may apply. Read the old name with care, since the weekly figure Anthropic gives for Ultra is 10 times Pro. For comparison, the Max plan is $100 a month with five times Pro's usage.